**Q: My agent in C# has a `while` loop that runs whatever tool Claude asks for, sends the result back and repeats. It works, but it's tedious to maintain. Can the SDK run that cycle for me?**

It can. The Anthropic C# SDK includes `BetaToolRunner`, a helper that runs tool execution loops automatically. Bring it into scope with this import:

```csharp
using Anthropic.Helpers.Beta;
```

Two details matter before you replace your loop. First, `BetaToolRunner` is a beta helper, so adopting it puts that part of your agent on beta functionality. Second, it is not a separate tools API. Tool use in the C# SDK is supported through the Claude API's Messages API, and the runner's job is to automate the loop of executing tools.